When a session fails on its runner, during checkout for instance, and the runner itself reports the failure, the useful evidence is in that runner's log. The same cause showing up across many sessions of a Claude Code self-hosted environment (public beta, Team and Enterprise plans) is a reason to inspect the repository setup and the image. The `spawn-runner` hook learns of this case on the new spawn request, provided the orchestrator runs Claude Code v2.1.318 or later: its `CLAUDE_RUNNER_SPAWN_REASON` variable reads `runner_reported_failure`.